**I'm reviewing a pull request that adds two Agent Skills, `data` and `anthropic-helper`. Both feel wrong, but what do I actually tell the author?**

They fail for different reasons. `anthropic-helper` contains a reserved word: the `name` field in `SKILL.md` cannot include `anthropic` or `claude`, which also rules out something like `claude-tools`. `data` is too generic, in the same category as `documents` and `files`. Warn the author against a third trap when renaming: vague names such as `helper`, `utils` and `tools`, so dropping the prefix to get `helper` doesn't solve it. Ask for names that state the activity, for example `analyzing-spreadsheets` or `managing-databases`.